A theater-listings app copies a sample configuration in which Claude trims long box-office pages with code before reading them. The app's Claude deployment is on Microsoft Foundry, hosted on Azure, and the developer is checking how much of the sample carries over.

Page reading does carry over, through the web fetch tool in the Messages API. Azure-hosted deployments support just one version, the basic `web_fetch_20250910`, so three features of later versions are missing:

- **Dynamic filtering** (from `web_fetch_20260209`), where Claude runs code to filter fetched content
- **Cache bypass** (offered by `web_fetch_20260309`)
- **Response inclusion** (added in `web_fetch_20260318`), a control for agentic workflows

The tool entry for this deployment is:

```json
{"type": "web_fetch_20250910", "name": "web_fetch"}
```

To keep large pages from consuming excessive tokens, the developer can set `max_content_tokens` on the tool. Foundry deployments hosted on Anthropic support all versions.